`category_uid` is `3` (Identity & Access Management) and `class_uid` is `3004` (Entity Management) on each Open Cybersecurity Schema Framework (OCSF) 1.6.0 event built from an Anthropic Compliance API `org_security_control_attestation_updated` activity. Both are constants, so they stay the same whatever the activity's `action` is. For an activity with the action `attested`, the event includes these values:

```json
"class_uid": 3004,
"category_uid": 3,
"activity_id": 1,
"type_uid": 300401,
"severity_id": 1
```